Two developers at a veterinary clinic-booking company compare their installs of the same reminder-drafting service. One machine picked up a 1.x release of the `anthropic` Python SDK. The other runs the same install command with no version pin and keeps landing on a 0.x release, with no error message.

The interpreter version explains the gap. The `anthropic` Python SDK 1.x requires Python 3.10 or newer, and the second machine runs Python 3.9. On 3.9, `pip` simply keeps resolving the last 0.x release, so the service continues to work there and nothing breaks until the project moves.

The installed SDK version can be read like this:

```bash
python -c "import anthropic; print(anthropic.__version__)"
```

To get 1.x on both machines, the team has to move the second one to Python 3.10 or later first.